Yuki leads a small web agency and likes labels. From one Claude Code session she wants a group of helpers called "design" and a second group called "backend", and she would also like to borrow the backend group from another session she has open.

Claude Code agent teams don't support either plan. The feature is experimental, enabled with `CLAUDE_CODE_EXPERIMENTAL_AGENT_TEAMS=1`, and lets a lead session coordinate independent Claude Code instances called teammates. A session has exactly one team, and that team is scoped to the session. She can't create additional named teams, and she can't share a team across sessions.

Within her one team, Yuki can still divide the work by having different teammates own the frontend, the backend and the tests. For her other session, cross-session messaging is the separate feature that lets Claude pass findings between sessions she runs herself.